Lena wants her budget chart to accept one more field. She opens the file that defines the agent, searches for the chart tools, finds nothing, and asks whether she will have to redeploy the agent to make the change.

She will not. In the copilot-kit-ag-ui quickstart from the anthropics/claude-quickstarts repository, the visual tool contracts, which are the tool definitions that the agent sees, live only in `server/src/vizTools.ts`. The agent file, `agents/financial-assistant.md`, does not put them on the Claude Managed Agent.

The `@ag-ui/claude-managed-agents` adapter registers the tools on each session as tool overrides, merged with the agent's own toolset. Because they arrive per session, changing a tool contract never requires re-provisioning. Lena edits `server/src/vizTools.ts`; the mapping from tool calls to React components is in `web/src/viz/renderers.tsx`.